Setting an app's monthly limit to $0 makes every Claude request from that linked third-party app get refused. Any other value has to be a whole number of US dollars, $1 or more. An app that has used up its amount stays blocked until someone raises the limit or the 1st of the month arrives in UTC. These values apply to the spend limit in linked billing, a beta feature of the Claude Console. An organization can go without a limit unless the app is in testing, where $50 or less is required.